**Formatting faults in generated Word tear sheets and their fixes**

Tables with black backgrounds, extra rule paragraphs below section headers, header key-value tables with visible borders, mixed bullet styles and absent footers are the defects that S&P Global's tear-sheet skill, in anthropics/financial-services, names as targets. Each has a matching control: `ShadingType.CLEAR` on all shading, `border.bottom` set on the heading paragraph, `borders: none` on the key-value table, `•` as the sole bullet character, and an exact footer structure. These controls are built into the skill's component functions; `createSectionHeader`, for example, draws its rule this way:

```javascript
border: {
  bottom: { style: BorderStyle.SINGLE, size: 1, color: COLORS.TABLE_BORDER },
},
```